An event planner finished a venue comparison an hour ago, yet Claude says it can't find the document. When Claude's Microsoft 365 connector misses a file that exists, these checks apply:

1. Verify that you can access the document directly in Microsoft 365.
2. Make sure it is in SharePoint or OneDrive and not stored locally on your machine.
3. Allow for delay, since recently uploaded files may take time to become searchable.
4. With a work or school account, specify the SharePoint site or library name in the prompt. On Enterprise plans, a blocked sensitivity label can also leave a document out.
5. Search by exact file name or unique keywords from the document.

The planner discovers that the comparison is still on her desktop. She uploads it to OneDrive, waits a while, and asks again using its exact file name.